**After enabling prompt caching, `input_tokens` dropped sharply on my Claude API calls. Did my context usage really shrink?**

No, the count has been divided among more fields. With prompt caching, a response's `usage` splits the input across `input_tokens`, `cache_read_input_tokens` and `cache_creation_input_tokens`. All three count toward the context window, so a cached prefix takes up window space just as uncached text does. To see how much of the window your input occupies, add them up:

```text
input in window = input_tokens
                + cache_read_input_tokens
                + cache_creation_input_tokens
```

The output that Claude generates for the turn, including any extended thinking, counts on top of that sum.